On his second day maintaining a desktop meeting client, a junior developer is asked to change how one settings screen behaves. He knows the feature he is after but has no idea which part of the documentation covers it, and he would rather not read everything in order.

His team uses the Zoom plugin, a partner-built Claude plugin in Anthropic's knowledge-work-plugins repository on GitHub. Its Meeting SDK skill has an Electron API Reference that sends readers to a separate file called the Module Map:

```markdown
Use [Module Map](module-map.md) to navigate quickly by feature area.
```

Because the Module Map is meant for navigating by feature area, it suits someone who starts from a feature. The link is relative, so he opens `module-map.md` in the same `references` folder as `electron-reference.md` and looks there for the area his task concerns.